Claude Code's screen reader mode lets a user attach a note to the answer given at a permission prompt. The steps are short: select one of the prompt's options, then press Tab. Anthropic listed this ability among the developer updates shipped the week of December 14–18, 2026, in a changelog post dated Dec 19, 2026.